Three routes lead to the same label on a Claude API spend limit increase request: an action by Anthropic, an admin acting in claude.ai, and a call to the API's approve or deny endpoint. In each of these cases the resolution is `decision`. The remaining case is a request approved automatically under the organization's auto-approval setting, and only then is the resolution `auto_approval`.